Market sizing, vendor evaluation, competitive positioning and forecasts are topics that a Claude user can ask about in ordinary, plain-language questions and have answered from IDC research. What comes back may be a vendor scorecard, a competitive brief or a sourced answer. The connector that provides this, as its listing in the Claude marketplace describes it, is IDC Quanta, which links Claude to IDC's research library.